To save eval money, the maintainer of a compiler-bug triage agent accepts any Claude model and effort pairing that beats the minimum score, even by one task. The model × effort walk, which searches such pairings (cells) for the cheapest one above a pre-registered quality floor, has a promotion rule against this. A cell whose margin over the floor is inside the noise bar, the measured swing between repeat runs, gets a second run before it becomes the incumbent that other cells are priced against. In a measured frontier-hard migration, the entry tier's medium-effort cell cleared the floor by one point, and that identical configuration later drew as low as 6 of 20. A lucky pass is the expensive error, since it sets the incumbent cost and can prune the true winner.